**I've hit my retry limit on `registration_pending` and people need the plugin back today. Is rolling back safe, and can I reverse it later?**

You can roll back if an earlier version worked, but one effect is permanent. In the Plugins API, set the plugin's `served_version_id` to that earlier version. The server registers that version's skills with claude.ai again, which is the step that makes them usable by members.

The same action pins the plugin, and the pin cannot be undone. From then on a newly uploaded version is not served by itself. It is served only when someone chooses it, so your eventual fix has to be uploaded and then set as `served_version_id`.